For an internal chat playground, a developer wants a menu containing every Claude model. His Python code calls the listing method, pulls `.data` off the result, and he is now sketching a loop to fetch further batches himself.

Neither step is needed. In the Anthropic Python SDK, `client.models.list()` calls the Claude Models API and returns a page object that auto-paginates, which means it fetches further pages of results on its own as the code iterates over it. The right way to go through all models is to loop over that page object directly and not use `.data`. With `client` as the SDK client:

```python
menu = [(m.id, m.display_name) for m in client.models.list()]
```

Each `m` is a model object, so the menu gets the exact model ID and the readable name, with no hand-written paging code.